Motherboard is a service knowledge platform built for field service teams, specifically those that maintain complex equipment and robotic fleets. It appears in Claude's marketplace on claude.com as a connector, at claude.com/marketplace/plugins/motherboard. The listing describes the connector as a way to read a company's service tickets, equipment records, SOPs (standard operating procedures) and service manuals in Claude, using the permissions the user already holds in Motherboard.